Summ's connector on the Claude marketplace lets an AI assistant find reconciliation issues in a user's crypto transaction data and work through them. The listing names three such issues: missing purchase history, negative balances and unpriced transactions. The user first connects their account at Summ, a crypto tax service, and then asks the assistant to look for these problems.